**My Claude Code cloud session won't install a marketplace from our GHES host, even though the session's repo is on that very server. Shouldn't same-instance always work?**

No, even same-instance installs can fail. Cloud sessions are not reliable for plugin marketplaces hosted on GitHub Enterprise Server (GHES).

A cloud session clones marketplaces inside its sandbox, which has two limits. It can reach a GHES instance only when the session's repository is on that same instance, so a different host is unreachable. Its git credentials are also scoped to the session's repositories.

Add the marketplace through another surface instead: the Claude Code CLI, managed settings with `extraKnownMarketplaces`, or claude.ai. The CLI and managed settings require git access to the GHES host from each machine. GHES support is available on Team and Enterprise plans.